**Why are we billed for work nobody asked Claude to do?**

*I believed Claude Tag only cost money when someone tagged it. Now analytics shows a slice called Proactive. What is that?*

Tagging isn't the only trigger for billing. Proactive, on the Claude Tag analytics page at `claude.ai/analytics/claude-tag`, is work Claude picked up or started on its own before anyone addressed it. When Claude opens a working session that way, the session bills to your organization's usage balance and is counted under Proactive.

Simply reading a channel is different. That falls under Monitoring and isn't billed. If you don't want Claude starting work by itself in a particular channel, turn off that channel's Respond automatically setting.